A board member at a fast-growing design-tools company wants a way to tell when it has become a lasting business rather than a bet on its founder. Anthropic's Founder's Playbook, its guide to building an AI-native startup, addresses this as the exit condition of the Scale stage, the phase after Launch. It calls the exit a threshold event rather than a single milestone: the company is sustainable even as the founder is, increasingly, not directly running day-to-day operations. The guide names three things the company has by then. It has demonstrated systematic growth. It has built organizational governance and compliance infrastructure that satisfies the most demanding external reviewers. It also has a solid answer to the question, "If a well-funded incumbent copied your product today, would your users stay?"